**Status says `"active"`, so my schedule is correct?**

*Just created a Claude Managed Agents scheduled deployment and was about to call it done.*

Look at `schedule.upcoming_runs_at` first. That array lists the next fire times, and it is the field that confirms your cron expression and timezone parsed as you intended. Creating a deployment (beta, `managed-agents-2026-04-01`) returns an object with a `depl_`-prefixed ID:

```json
{
  "id": "depl_01xyz",
  "status": "active",
  "paused_reason": null,
  "schedule": {
    "type": "cron",
    "expression": "0 20 * * 5",
    "timezone": "America/New_York",
    "last_run_at": null,
    "upcoming_runs_at": ["2026-05-09T00:00:00Z", "2026-05-16T00:00:00Z", "2026-05-23T00:00:00Z"]
  }
}
```

Those timestamps show the exact configured schedule. Actual execution is jittered by up to 15% of the interval between runs, with a 5-second floor and a 9-minute cap.